**`configs`, `confirm`, and `tool_configs` on the computer toolset**

`configs`, `confirm`, and `tool_configs` (`toolConfigs` in TypeScript) are accepted by `BetaAbstractComputerToolset20260801`, the beta computer use class in the Claude Python and TypeScript SDKs, and you pass them the same way as for the browser toolset class. Three browser features are absent: the URL policy, the file policy, and the state report. Any computer tool your subclass implements is enabled by default, while a tool with no implementation goes to the API marked as disabled.